Only one combination of needs points a Zoom Team Chat integration to the user-level Team Chat API: no rich interactive messages, no webhooks (for slash commands or button clicks), and messages that should appear as the user. Any other outcome lands on the bot-level Chatbot API, whether because rich interactivity is required, because webhooks are required, or because messages should not come from the user. Interactivity is checked first, webhooks second and sender identity last. This logic is the decision tree in the Zoom plugin's team-chat API Selection Guide, published in the anthropics/knowledge-work-plugins repository.